A trivia-night app verifies each round's twenty answers against a facts database, one model turn per question. Its developer wants them all checked in a single script and prefers to stay in the Haiku family.

Programmatic tool calling does that: Claude writes code that calls the lookup tool in a code execution container and returns only the mismatches. It works in the Messages API with code execution tool version `code_execution_20260120` or later.

The model to set is Claude Haiku 5.5 (`claude-haiku-5-5`), the only Haiku listed for the feature. It is listed on every supported platform: the Claude API, Claude Platform on AWS, Claude Models on Google Cloud (Anthropic managed) and Microsoft Foundry (hosted on Anthropic). Claude Haiku 4.5 accepts `code_execution_20260120` and later tool versions but does not support programmatic tool calling.